**Q: I run a small shop and have always assumed a custom app was out of reach. How much money and time is Vibecode supposed to save compared with hiring developers?**

Anthropic's case study on Vibecode, the platform for building apps from a phone by talking with Claude, gives figures for both. On cost, it says Vibecode with Claude reduced average app development cost from $50,000 to $100. For comparison, it describes traditional mobile apps as requiring $10,000 to $50,000 or more, along with months of work with development teams. On time, it reports that the path from idea to App Store publication was compressed from months to under one hour. These numbers are the case study's claims about Vibecode's results.